A consultancy ships the same meeting-notes product to clients on several clouds, and its release calendar holds a single shutdown date per Claude model. One client on Google Cloud reports seeing a different status.

The applicable date depends on who operates the platform. Anthropic's published dates cover the Anthropic-operated platforms: the Claude API, Claude Platform on AWS, Claude Models on Google Cloud (Anthropic managed) and Microsoft Foundry. If one of those has a different date for a model, Anthropic lists it with the platform's name. Amazon Bedrock and Claude Models on Google Cloud (Google managed) are partner-operated and set their own retirement schedules, so lifecycle status and dates can differ there.

The consultancy asks which Google Cloud offering the client uses, then tracks dates per platform, using the Bedrock (`bedrock-mantle`, `bedrock-runtime`) and Google-managed model tables for the partner ones.